# Decision guide: which route deletes your Claude account?

The way to delete an account depends on how you use Claude. Work through these questions in order.

**Is your product a commercial one?** Anthropic separates consumer products from commercial products. Claude for Work and the Anthropic API are commercial products, and they have their own guidance. The "Delete Account" procedure described below is for consumer products such as Claude Free, Pro and Max, and it also covers Claude Code when it is used with an account on one of those plans.

**Do you reach Claude through another company's service?** Someone who uses Claude through a third-party service, for example Quora's Poe or Slack, has to ask that service provider for account deletion.

**Does your account say that you must contact Anthropic?** Some scenarios require Anthropic's team to be contacted before a consumer account can be deleted. When this applies to you, a note appears in your account.

**Are you on Pro or Max?** Cancel the subscription in the Billing settings first, and wait for the current subscription period to end so that the subscription lapses.

**Otherwise, or once the subscription has lapsed,** delete the account yourself. After logging in, click your name or initials in the lower left corner, choose "Settings," open "Account," click "Delete Account" and follow the prompts. This action is permanent.